Olu asks Claude Code to publish an HTML report, exported from an old reporting tool, as an artifact. No page appears. The Artifact tool result says:

```text
file_path: the source file is not valid UTF-8 text (first invalid byte at line 12, column 40). It may be saved in another encoding or contain binary data. Rewrite it as UTF-8, then publish again. Nothing was published.
```

From v2.1.267 on, Claude Code checks the file and refuses the publish before uploading anything in two cases: the file's bytes don't decode as text, or its text already contains the replacement character `U+FFFD`. The second case has its own message, which begins `file_path: the source file has the replacement character U+FFFD`. Either way, the line and column mark the first position to fix. When more positions follow, the message adds a count such as `(+2 more)` after the position, telling Olu how many other spots remain.